Earn-out milestones in a post-closing tracker always belong to finance, while legal tracks only the dates. Accordingly, Claude is told to add earn-out measurement and payment dates from the purchase agreement to `pa_dates.earnout_milestones` with the owner set to "finance". Two other key dates come from the same agreement: the deadline for Required Consents and any escrow release dates. The extraction is performed when initializing integration-management, a skill in the corporate-legal plugin of Anthropic's claude-for-legal repository.